While drawing up a shortlist of advisers, a procurement manager at a shipping company asks a colleague whether Bain has any official standing with the maker of Claude, or merely uses the product.

Bain & Company does have a formal standing. As announced on August 25, 2026, Bain joined the Claude Partner Network as a Global Premier partner. Global Premier is the network's top tier. The membership came as part of a global partnership between Bain and Anthropic, meant to help enterprises go from AI experiments to deployments with measurable business results. Bain is also a user: it rolled out Claude to all 19,000 of its employees, for client work as well as internal operations.